**`model_does_not_support_mid_conversation_system` with supported subagents**

*My Claude Managed Agents setup has Claude Sonnet 5 as the primary model and subagents on Claude Opus 4.8. Sending `system.message` fails with `model_does_not_support_mid_conversation_system`. Opus 4.8 supports it, so why the error?*

Only the agent's primary model is checked. A `system.message`, which appends system-level context mid-session, lands on the primary thread only, so subagent models are not considered. Your primary model is Claude Sonnet 5, which is unsupported, and the event is rejected with that validation error regardless of what the subagents run.

The reverse arrangement passes the model check: with Claude Opus 4.8 as primary, subagents on Claude Sonnet 5 do not matter. To use the event, give the agent a supported primary model, such as Claude Opus 4.8 or Claude Sonnet 5.5.